# Worked Example: A Plugin Author Uses Claude Code 2.1.101 and 2.1.105

Suppose a developer maintains a Claude Code plugin that ships a hook, a skill and a background monitor. Four situations come up, and changes in two releases settle them.

**Stopping compaction.** The developer wants a hook that can prevent a session from being compacted. PreCompact hook support, added in 2.1.105, offers two ways to block compaction. The hook can exit with code 2, or it can return this JSON:

```json
{"decision":"block"}
```

**Adding a monitor.** For background monitoring, the developer adds a top-level `monitors` key to the plugin manifest. Claude Code 2.1.105 introduced this key, and it auto-arms at session start or on skill invoke.

**Writing the skill description.** The draft description runs to 900 characters. That length exceeds the old listing cap of 250 characters but fits within the cap of 1,536 characters set in 2.1.105. Had the text been truncated, the startup warning added in that release would report it.

**Testing in other setups.** A tester mistypes a hook event name in `settings.json`. Before 2.1.101, an unrecognized hook event name caused the entire file to be ignored, and from that release it no longer does. Another tester works where `allowManagedHooksOnly` is set and where managed settings force-enable the plugin. Under 2.1.101, the plugin's hooks run in that arrangement. To repeat a test, the developer titles the session with `/rename` or `--name` and then uses `claude -p --resume <name>`, which has accepted such titles since 2.1.101.